A news aggregator tags and condenses articles all day, and its finance spreadsheet predicts monthly spend from token counts measured on Claude Haiku 4.5. After a switch to Claude Haiku 5.5, the same articles register noticeably higher counts, although the prompts are unchanged.

The cause is the tokenizer, which splits text into the tokens that the Claude API counts. Claude Haiku 5.5 uses the newer tokenizer shared with Claude 4.7 and later models, and identical text produces approximately 30 percent more tokens than on Claude Haiku 4.5. The exact increase depends on the content. Request and response shapes don't depend on the tokenizer, but anything measured or budgeted in tokens shifts. The developer should recount the prompts, revisit `max_tokens` values, and redo the cost estimates in the spreadsheet.